A `user_agent` of `UNKNOWN` and an `ip_address` of `0.0.0.0` are what the Compliance API Activity Feed returns on an activity that belongs to a member's account when it was recorded for an unverified email domain. In the same situation, `claude_user_settings_updated` shows `null` for each `previous_value` and `current_value`. Verifying the member's domain brings back most, though not necessarily all, of the real details. These substitute values are the feed's placeholders.